**Importing and raising `ToolError`**

`ToolError` comes from `mcp.server.mcpserver.exceptions` in version 2 of the MCP (Model Context Protocol) Python SDK. A tool imports it and raises it inside a function decorated with `@mcp.tool()`. In this example, `book_room` takes a room ID, a day and an hour, and raises the error when the booking API answers with status 404.

```python
from mcp.server.mcpserver.exceptions import ToolError

@mcp.tool()
async def book_room(room_id: int, day: date, hour: int) -> dict[str, Any]:
    response = ...  # send the booking to the booking API
    if response.status_code == 404:  # no room has this ID
        raise ToolError(
            f"No room has the ID {room_id}. "
            "Call find_available_rooms to look up the room's ID."
        )
    ...
```